Before every board meeting, an executive assistant hunts through Google Drive for last quarter's deck, downloads it, and attaches it to a chat so that Claude can summarize it.

Connecting the app removes those steps. In the unified Claude experience, where chat and Claude Cowork share one conversation, the apps you've connected are available to Claude during a task, so it can look up the files and messages it needs. Google Drive, Gmail, Microsoft 365, and Slack are examples.

She connects Google Drive in **Customize > Connectors**, at claude.ai/customize/connectors. If her sidebar shows **Plugins** or **Explore** instead, she connects it there. Once Drive is connected, she asks "Find last quarter's board deck in my Drive and summarize its main points." Claude searches her Drive for the deck and replies with the summary.